A mentor told Tomás, a junior mobile developer, to choose "Yes, and use auto mode" once Claude Code finished its proposal. His screen shows "Yes, auto-accept edits" in that spot, and he wonders whether his installation is broken.

Nothing is wrong. When Claude Code's plan mode (the mode where Claude proposes changes before working) presents a finished plan, the wording of this approve option depends on the session. It normally reads **Yes, and use auto mode**. Where auto mode isn't available to the session, the label becomes **Yes, auto-accept edits**, which is what Tomás sees. A session started with bypass permissions enabled shows **Yes, and switch to BYPASS PERMISSIONS (no further prompts) for this session**.

Tomás should read the label before selecting it, since approval moves the session into the permission mode that the label describes. The `bypassPermissions` mode is meant for isolated containers and VMs only.